`usageTags` is the key in the Claude Desktop configuration where an admin defines Cowork usage tags. Defining tags there is the first step in using the feature, which is in beta for organizations running Claude Desktop on a third-party cloud. The tags are labels, such as client, that people then fill in on their Cowork projects so that usage can be broken down by them. The key name is written as follows:

```
usageTags
```